**`RedisSessionStore` key scheme**

`RedisSessionStore`, the reference Redis adapter for the `SessionStore` transcript protocol in the Claude Agent SDK for Python, lays out its data under four kinds of key. Two are lists that hold transcript entries, one is a set that tracks a session's subpaths, and one is a zset (sorted set) that indexes a project's sessions by modification time in milliseconds. The separator is `:`, so a `project_key` or `session_id` derived outside the SDK must not contain it, or data from different keys would mix.

```
{prefix}:{project_key}:{session_id}             list   — main transcript entries (JSON each)
{prefix}:{project_key}:{session_id}:{subpath}   list   — subagent transcript entries
{prefix}:{project_key}:{session_id}:__subkeys   set    — subpaths under this session
{prefix}:{project_key}:__sessions               zset   — session_id → mtime(ms)
```